**My plugin ships a Python MCP server. What should `.mcp.json` look like so the Claude plugin directory accepts the pinned dependencies?**

Start the server with `uv run` against a committed `uv.lock`, using this entry. Keep the options in exactly this order and swap in your own server name and script:

```json
{
  "mcpServers": {
    "my-server": {
      "command": "uv",
      "args": [
        "run",
        "--directory", "${CLAUDE_PLUGIN_ROOT}",
        "--project", "${CLAUDE_PLUGIN_ROOT}",
        "--frozen", "--isolated", "--no-dev", "--no-build", "--no-config", "--no-python-downloads",
        "${CLAUDE_PLUGIN_ROOT}/server.py"
      ]
    }
  }
}
```

`${CLAUDE_PLUGIN_ROOT}` is the variable Claude Code sets to the plugin's installation directory. Running packages from PyPI is an option for organizations with Verified status. Expect a reviewer hold even with this entry, because the directory holds `uv run` with `--frozen` or `--locked`.